To teach small business owners how to use Claude with the tools they already run on, Anthropic said the companies behind its integrations would hold free, live sessions in the fall. Attendees learn what a partner's connector does inside Claude and how their data moves between that tool and Claude, and they run a workflow live before the session is over. Anthropic announced 14 technology partners as hosts, scheduled from late September through November, under the name Claude for Small Business partner webinar series.